**Q: Our GitLab-synced plugin marketplace in Claude ran fine for months, and now it throws an error starting with "Authentication to … failed." What changed?**

The problem is the access token. For a GitLab-synced organization plugin marketplace on Claude Team or Enterprise plans, an error that starts with "Authentication to … failed" or "Access denied" means that the token has expired, was revoked, or lacks a required scope or role.

The fix is the same in each case. Create a new token with the scopes and role that GitLab marketplace setup requires. Then open your GitLab configuration, which lives in Organization settings > Git providers, and paste the new token in under Edit > Access token.